**Q: Hook keeps timing out. I assume the plugin-dev advice is just to raise the timeout?**

No, raising the timeout isn't among its suggestions. For a Claude Code hook that times out, the plugin-dev hook-development scripts README lists three remedies: reduce the timeout in `hooks.json`, optimize the hook script's performance, and remove long-running operations. The toolkit's utility scripts relate to these steps. `hook-linter.sh` includes long-running code detection, `validate-hook-schema.sh` checks that timeout values are in valid ranges, and `test-hook.sh` measures execution time and accepts a timeout in seconds through `-t` (default 60):

```bash
./test-hook.sh -v -t 30 my-hook.sh test-input.json
```